A data manager's trial is ending on schedule, and he wants a checklist of what remains between the final patient appointment and putting the files away. Anthropic's clinical-trial-protocol skill, in the anthropics/healthcare repository, describes study closure at planned completion in protocol Section 10.2, separately from early termination. It lists eight items:

1. The last participant completes the last visit.
2. All data are collected and entered.
3. All queries are resolved.
4. The database is locked.
5. The statistical analysis is performed.
6. The final study report is prepared.
7. Close-out visits take place at all sites.
8. Study records are archived.

In this list, resolving queries comes before the database lock, and the lock comes before the statistical analysis.